**Design note: where to get Cowork and Claude Code session content**

*Context.* A security team at a Claude Enterprise organization needs to read what was said in Cowork and Claude Code sessions. The platform team already runs a collector that receives OpenTelemetry data, and the question is whether to build on it or on the Compliance API, Anthropic's interface for audit and governance records.

*Option A: OpenTelemetry.* Claude Code monitoring and Cowork's OpenTelemetry logging push telemetry to our own collector as events occur. Each event can carry token, cost, and host metadata. Prompts and responses can be captured this way too, so the option is technically possible.

*Option B: the Compliance API.* This path is pull-based. It lists the sessions users run in Claude apps and agents, then returns a session's retained transcript from Anthropic when we ask. Both steps require a Compliance Access Key, and the one we already hold is the right key type.

*Considered and set aside: inference hooks.* These hand each governed prompt to the organization's AI security server ahead of inference, where it can be denied in real time. That is inline control, while our need is after-the-fact review. The Compliance API covers review and also returns richer material, such as full non-text files and organization settings.

*Decision.* Session content comes from the Compliance API, which is what Anthropic recommends for retrieving the content of Cowork and Claude Code sessions. The collector stays in place for live token, cost, and host telemetry.